Lena is listing her robotics firm's integrations and asking which passwords and keys can stay on the company's own machine, with only a pointer saved on claude.ai. That pointer is a secret reference, `secret:<id>`, resolved by Claude Code's self-hosted Agent Proxy from its secrets file. It works in these credential fields only:

* a bearer header value
* a basic password
* an OAuth 2.0 client credentials client secret or private key
* an OAuth 2.0 JWT bearer private key
* an AWS SigV4 secret access key
* a Google Cloud service account key, along with any additional header values saved with it

When she saves a credential, Anthropic refuses a reference placed in any other field. It also refuses any other kind of reference, so entering `file:<path>` on claude.ai fails. A `file:` path belongs in the secrets file entry's `material` field on the proxy's side.